**Comparison: build times at Datadog, by hand and with Claude Code**

A claude.com article dated July 21, 2026 gives durations for four Datadog projects. At that date, it reported, every Datadog engineer used AI coding tools for production code, with Claude Code driving at least two-thirds of that.

| Project | How it was built | Time |
|---|---|---|
| Courier, a distributed queuing system introduced in 2024 | Completely by hand, from scratch | One year |
| Refactor of a custom protobuf parser | With Claude Code | Three days |
| Rewrite of a metrics control from FoundationDB to Postgres | With Claude Code | Under three months |
| Helix, a Kafka-comparable streaming service | Mostly by Claude Code, one human steering | A few days to be fully functional, according to Sesh Nalla |

Nalla, Datadog's VP of engineering, locates Courier's difficulty in making the interactions between parts observable, testable and verifiable. The team was rigorous with formal modeling and simulation, and raised that rigor where mistakes would be expensive or hard to reverse.

The Helix figure covers construction only. Nalla says that shadowing it revealed opportunities where it could be 2x to 5x cheaper, but operational hardening was earned only over time and by more than one person. Helix was still rolling out as of the article.

The human role also differs across the rows. With agents, Nalla says, engineers shape the work instead of writing the code, choosing what the agent sees, which tools it has, what counts as success and how failure should be detected. He compares it to being "promoted three levels up into the management chain," which engineers didn't sign up for.